Support agents at a telecom provider lost access to a ticket-lookup MCP server in Claude Enterprise when its MCP tunnel was archived over a suspected intruder in the cluster. The old stack is stopped, its credentials are deleted, and the team wants the tool working again.

Archiving is permanent, so service returns through a new tunnel, which the Owner and the engineer set up together. First, rebuild or replace any cluster or host that could be compromised. Next, choose the files: new ones if the old banner said "This is a beta tunnel," or updated ones if you keep your Helm values or `.env`. Then follow the Helm setup or the Docker Compose setup, using new tokens and a new certificate authority (CA). Finally, add the connectors again with their new URLs.